# The AWS files on an SSH host and how to protect them

The AWS files on the host of a Claude Desktop SSH remote session on Amazon Bedrock decide which AWS account receives the Claude Code engine's requests and which `credential_process` program runs outside the sandbox. Four measures protect them:

* Use regular files, not links, in their own folder directly under the home directory, such as `~/.aws`, with no project files in it.
* Let only the user who signs in read or write the files and their folder.
* Use `allowedWorkspaceFolders` to keep sessions from starting in the home directory itself.
* Prefer credentials that expire.